A salary negotiation simulator offers a settings slider for how much of Claude's past reasoning stays in a practice session, running from zero to everything. The developer needs to translate slider positions into API values.

On the Claude API, the matching control is `keep` in the `clear_thinking_20251015` strategy of context editing, which is in beta under the header `context-management-2025-06-27`. It defines how many recent assistant turns hold on to their thinking blocks, and it takes two forms:

```python
# Last 3 assistant turns, counting the turn in progress
{"type": "clear_thinking_20251015",
 "keep": {"type": "thinking_turns", "value": 3}}

# Every thinking block
{"type": "clear_thinking_20251015", "keep": "all"}
```

The number must be greater than 0, so the slider has to start at 1. Its top position should send the string `"all"`. The chosen edit belongs in `context_management["edits"]` on `client.beta.messages.create(...)` in the Python SDK.